# Customer-managed encryption keys on Claude Platform on AWS: scope and prerequisites

With customer-managed encryption keys (CMEK) on Claude Platform on AWS, an organization creates an AWS KMS key inside its own AWS account and attaches that key to a workspace. The Claude Console tells you whether this is the right procedure: the sidebar must show **Account managed by AWS**. An organization whose sidebar lacks that label uses a different procedure, called "Set up CMEK with AWS KMS".

Three prerequisites concern the organization and the person doing the work. CMEK has to be turned on for the organization. The person needs the **Admin** role in the Claude Console. In the AWS account that hosts the organization, that person must also be able to create KMS keys and set their key policies, which corresponds to `kms:CreateKey` and `kms:PutKeyPolicy`.

Two further conditions affect the attach step. The Compliance API must be on, and Anthropic must have approved the organization for Access Transparency. If either one is missing, Anthropic can refuse to attach the key.

The last prerequisite is the workspace itself. It must have no key attached yet, and the Default Workspace is not eligible. A newly created workspace is the best candidate, because data that already exists stays under Anthropic's key after your key is attached. A team that has done all of its work in the Default Workspace therefore needs another workspace for CMEK, and creating one for the purpose satisfies both the rule and the recommendation.